# Worked example: two tasks at once in the Claude Code VS Code extension

Dana is fixing a login bug with Claude in the chat panel of the Claude Code VS Code extension, and she also wants a set of tests written.

**Opening a second conversation.** She runs **Claude Code: Open in New Tab** from the Command Palette and describes the tests there. **Claude Code: Open in New Window** would also have let her work on the second task in parallel.

**Reading the tab icons.** Back on the bug, Dana notices a blue dot on the icon of the tests tab. Blue means that Claude is waiting for her permission, so she switches over and answers. Later the same icon carries an orange dot, the signal that Claude finished while the tab was hidden.

**Unblocking a slow command.** In the bug conversation, a command is keeping Claude waiting. Below the command's entry in the chat panel she clicks **Run in background**. Claude carries on with its turn and gets a notification when the command completes. The same action works for a subagent that holds Claude up, although it isn't always shown.

**Checking what is running.** Dana types this in the prompt box:

```text
/tasks
```

The agent map opens, listing the session's subagents and background tasks, including her dev server. Clicking the dev server's row opens its card, where she can read its activity or stop it.

**Trying another fix.** Claude's first fix doesn't convince her. Once Claude has finished responding, she types `/fork` in the prompt box, which lets her pursue a second approach from the same conversation history.